A company with two Anthropic organizations shouldn't plan on sharing one bucket between them, because each bucket is meant for a single organization. The same bucket brings two more conditions. Dropping it removes the workspace from Enterprise Frontier Safeguards (EFS), although switching to a different bucket is possible. Using it can leave Access Transparency, which logs Anthropic personnel access to covered data, on permanently. In the EFS beta on Claude Platform on AWS, this partly reversible arrangement is called customer-owned storage.